# True or false: four claims about Sealed Safety Data retention

Enterprise Frontier Safeguards (EFS) is in beta. It writes Sealed Safety Data, meaning prompts, responses, and model reasoning encrypted in Anthropic's format, to a bucket in the customer's own cloud account. Decide whether each claim holds before reading the answer.

**"Claude Platform on AWS has a different retention limit from the other platforms."**
False. The retention period is up to 28 days after the request is sent, and that figure is shared by Claude Platform, Claude Platform on AWS, and Claude Models on Google Cloud (Anthropic managed).

**"The retention period is always exactly 28 days."**
False. "Up to 28 days" names a maximum, not a fixed length. The starting point for measuring it is the moment the customer sends the request.

**"A Claude Platform customer with an Amazon S3 bucket has no cleanup to configure for this data."**
True. Anthropic itself deletes expired objects from the S3 bucket, so the customer sets up nothing for that purpose. One exception matters: old versions and some objects stay longer, so the bucket can still hold items older than the retention period.

**"In Google Cloud Storage, an object is gone for good the moment it is deleted."**
False. Removal takes two steps there. First the bucket's lifecycle rules delete the object after it's 28 days old. Permanent removal follows, no sooner than a day afterward.

The third answer is specific to Amazon S3 on Claude Platform, and the fourth to Google Cloud Storage buckets. The first two describe the retention period on all three platforms.